A cleanup job at a real-estate listing company tries to delete old instruction bundles and counts on an error to protect any that still have revisions. The team is about to drop a beta header.

These bundles are custom Agent Skills, versioned folders of instructions, scripts and resources managed by the Skills API on the Claude API. With `skills-2025-10-02`, deleting a Skill returned a 400 error while any version existed. Without the header, `DELETE /v1/skills/{skill_id}` removes the Skill together with all its versions, so the job needs its own safety check. In Python:

```python
client = anthropic.Anthropic()

client.skills.delete(skill_id="skill_01AbCdEfGhIjKlMnOpQrStUv")
```

Deleting a Skill's only version changed the opposite way. The beta allowed it and left a Skill with no versions. Without the header it returns a 400 error, so upload a replacement version first or delete the whole Skill.